Letting Claude join a meeting that has people from outside the organization is a different setting from letting members add Claude to their meetings. The Claude Compliance API keeps the two apart in the `ClaudeOrganizationSettingsUpdated` activities that `GET /v1/compliance/activities` returns. In `updates`, a change about meetings with outside people is typed `claude_meetings_external_guests_enabled`, and a change to the Claude Meetings setting itself is typed `claude_meetings_enabled`.